The ICD-10 Codes connector, which the icd10-cm-skill in anthropics/healthcare uses for diagnosis lookups, returns codes that are already complete. They include 7th characters (A/D/S) and X placeholders for injury codes. The skill's lookup step therefore tells Claude to copy each code exactly as returned. A dot stays if the connector includes one, and no dot is added if it does not. Claude is told not to reformat, strip or extend what the connector provided.